A solar installer's back office kicks off an eight-hour shading simulation at closing time and nobody touches the session overnight. By morning it is idle with an error and has no result.

The company uses Claude Managed Agents (beta, header `managed-agents-2026-04-01`) on Claude Platform on AWS, and the simulation is an MCP Task, a long-running MCP call in a session with async tools. On that platform, a session requires reauthentication 6 hours after the last user event. If a task is still open then, the session goes idle with an error and the script doesn't get the result.

The fix is to send a `user.message` before the 6 hours pass. That message doesn't reauthenticate a subagent's thread, so the simulation should run on the primary thread instead of being delegated to a subagent.